**What happens if I attach task metadata and the MCP server on the other end doesn't do tasks? Am I stuck?**

No, there is a fallback. SEP-1686, the MCP tasks proposal created 2025-10-20, says a receiver without task support ignores the task metadata in your request and processes the request normally. Such a receiver never sends `notifications/tasks/created`, the message that otherwise announces a task is ready for polling. Without that notification, you as the requestor can simply wait for the response to your original request. This behavior comes from the experimental tasks design shipped in the `2025-11-25` specification; the draft specification moves tasks into the `io.modelcontextprotocol/tasks` extension, so check current requirements there.